**What deleting a Claude conversation removes, and what it leaves**

On Anthropic's consumer products, such as Claude Free and Claude Pro, a user can rename or delete a conversation with Claude at any time. The controls exist on the web, in Claude for iOS and in Claude for Android. Commercial products, such as Claude for Work and the Claude API, are covered by separate guidance, so the rules below apply to consumer accounts.

Deletion happens in two stages. The conversation disappears from the user's conversation history immediately. Anthropic's back-end systems then delete it within 30 days. A user who sees a chat vanish from the list has therefore seen the first stage, and the second may still be under way.

The effect is limited to the conversation that was deleted. Other data associated with the account, including projects and account information, is kept until the user deletes that data or deletes the account. Clearing every chat from the history does not clear a project.

Claude Duet is a separate case. It has its own way to delete data, so a person who wants Claude Duet data removed uses that process instead of the conversation "Delete" option.

The widest option is deleting the account, which is how a user deletes all data associated with a Claude account. This step is permanent. After it, the user cannot recover the account or its conversation data.